When Anthropic's code migration kit was first dogfooded, the target was toml 0.10.2, the MIT-licensed Python package on PyPI, which was migrated to TypeScript. The rules that governed that translation were kept as a record of the run rather than as something to execute. They can be read in the GitHub repository anthropics/code-migration-kit-with-claude-code at `examples/run1-toml/RULEBOOK.md`, under the title "Translation Rulebook — Python (toml 0.10.2) → TypeScript".